Drivers, depots and a decade-old routing system all feed a furniture delivery company's dashboard. One sends `.xls` sheets, another XML, a third JSON. The developer has begun writing converters that flatten everything to CSV before Claude analyzes it.

The converters can be skipped. The Claude API's code execution tool (`code_execution_20260120`), which lets Claude run code in a sandboxed container, accepts these data files for upload: CSV, Excel in both `.xlsx` and `.xls` form, JSON and XML. Text files are supported as well, such as `.txt`, `.md`, `.py` and `.js`, so a dispatcher's notes or an existing Python cleanup script can be uploaded alongside the data. Inside the container, Python 3.11 comes with libraries such as pandas and openpyxl for working with the files. The container's disk holds 5 GiB.